**Append the summary, or replace the old messages?**

*After compacting four messages I was going to push the result onto the end of my array, as with any assistant response. Correct?*

On-demand compaction (a Claude Platform beta, header `compact-2026-09-04`) calls for replacement. The `compaction` block, which holds the summary and its signature, substitutes for the messages it covers. Delete those four, make the block the first thing in `messages`, and put the next user turn after it:

```json
"messages": [
  {"role": "assistant", "content": [
    {"type": "compaction", "content": "Summary of the conversation: ...", "signature": "EuYBCkQY..."}
  ]},
  {"role": "user", "content": "What should we tackle next?"}
]
```

Claude then receives the summary in the position the removed messages occupied. Keep the block unmodified, and send the beta header with this request too.